**I assumed my Anthropic Interviewer answers are only read by researchers and never touch model training. Is that correct?**

That assumption is too narrow. Under the Supplemental Anthropic Interviewer Privacy Policy, Anthropic may use Study Participation Data to conduct research and also for product and model improvement. Study Participation Data means your responses plus the associated study metadata, account data, and participation metadata from an Anthropic research study, survey, or interview. Among the processing purposes that the policy lists, two concern improving the Services and conducting research: one excludes model training and the other explicitly includes it. Model training is therefore a stated possible use of what you contribute as a participant.